Tool search, programmatic tool calling, prompt caching and context editing can be combined on Claude Platform, since each handles a different part of the tool context problem. A long-running agent might use three at once: tool search so that fewer tool definitions load, prompt caching to amortize the cost of the definitions that remain, and context editing to trim stale tool results as the conversation grows.